A minimum of 5-10 deals, preferably completed within the last 3-5 years and with the newest counting most, makes up a typical set of past acquisitions used to value a company. Each deal should come from the same or a similar industry, involve a business with similar characteristics and between 0.5x and 2x the size of the company being valued, and have been both announced and closed, not withdrawn. These criteria for precedent transactions analysis are given in `valuation-methodologies.md` of Anthropic's initiating-coverage skill (anthropics/financial-services repository).